**A conversation about a deploy that finished in silence**

"The deploy job ended and the user saw nothing," said the junior developer. Their application used async tool calls on the Claude API, with a `wait` tool that Claude calls while work is pending.

Her colleague asked what the final result contained. Nothing, she said: the last log lines had gone out in a running result, so she sent `completed` with no `content`. "The API allows that," he replied, "but Claude might call `wait` for more output. Send something short, like `Job 19 has finished.`"

She mentioned another case. Claude had answered the job's first running result with an empty response, which she left out of `messages`. When the job ended, she appended the outcome to that block's text. He explained that the API accepts the combined block, but the words saying the job is still running can lead Claude to call `wait` without reporting. The block should be replaced by the final result alone, with the job ID kept.

"And when two jobs run, and Claude reports on one before waiting on the other?"

"Then the report is text ahead of a tool call. Some models can return that as a `thinking` block, and at their default `thinking.display` it's empty, so there's nothing for you to show."

His remedy was a tool that sends the user a message. It goes in `tools` on the first request, just as the wait tool does. The system prompt tells Claude to use it for those reports and to answer in ordinary text whenever no call is running.